# Permission modes and the terminal resume path in Claude Code

Every Claude Code session runs in a permission mode, such as `plan`, `auto`, Manual or `bypassPermissions`. The mode in which a resumed session starts depends on the route taken back to it. There are five routes: the terminal, non-interactive runs with `-p`, the chat panel of the VS Code extension, the session picker at launch, and `/resume` inside a session. Their rules cover only the case where Claude Code loads the conversation from its transcript, the local file in which the session is saved. A background session that is still running keeps its present mode when you open it.

The terminal route means `claude --continue`, `claude --resume <session-id>`, or `claude --resume <name>` where the name matches a single session, all without `-p`. Its general rule is restoration: the session returns in the mode it was in, unless `--permission-mode` or `--dangerously-skip-permissions` overrides it. Four ending modes carry exceptions.

**Plan.** The session normally returns in plan mode. It gets a new session's starting mode instead if you pass `--fork-session` (which resumes a copy of the conversation), if a deny rule removes the `ExitPlanMode` tool, or if `permissions.denyInsteadOfPrompting` is on.

**Auto.** The `auto` mode is restored only while your account still meets the auto mode requirements.

**Manual.** Where a new session would start in auto mode because of the built-in default, the resumed session stays in Manual. Where a `defaultMode` from a settings file takes effect, that configured mode wins and the session starts in it.

**Bypass.** A session that ended in `bypassPermissions` starts in whichever mode a new session would get.